Months ago, Hana's team set up its brand colors and components at claude.ai/design, the standalone Claude Design site. Now she wants Claude to use that same look in ordinary chats and in Claude Code, and she is about to rebuild everything from scratch.

Migrating the existing design systems saves that effort:

1. Open the "Design" tab at the bottom of the Claude sidebar.
2. Click "Migrate team design systems" in the banner.

Each design system turns into an artifact that Claude can use in any chat, Claude Code included. The migrated versions may need some cleanup, so each one displays a banner offering "Let Claude clean it up." When Hana clicks it, Claude tidies that system's guide, tokens, and components.

Design systems are in beta on Pro, Max, Team, and Enterprise plans. On Enterprise, an owner has to turn them on first.